**Requirements for sending `tool_addition`**

`tool_addition` blocks add a tool or change an existing tool's definition while the originally sent tools stay as they were. Three conditions apply on the Claude API. The block travels in a mid-conversation system message (`{"role": "system"}`), so the model must support those messages, which Claude Sonnet 5 does not. The request needs the `inline-tools-2026-09-15` beta header. The platform must accept that header. Even with all three met, certain conditions still cause a prompt cache miss.